**Data foundations for analytics agents: Anthropic's approach**

In the June 3, 2026 article "How Anthropic enables self-service data analytics with Claude," Josh Cherry, Clement Peng, Johanne Jiao, Justin Leder and Chen Chang of Anthropic's data team named the failure they saw most often in analytics agents. By far the most common problem, they wrote, is that the agent cannot map a concept such as "revenue for product X" to the single correct table, column and metric definition. The usual cause is that several plausible candidates exist, each implemented in a subtly different way.

The team's remedy is fewer logical models under heavier governance. A data team curates a small set of canonical datasets, each a single source of truth that is clearly owned, consumption-ready and discoverable, and then aggressively deprecates the near-duplicates. Physical rollups and caches keep their value for cost and performance, but they should derive mechanically from the canonical models instead of standing beside them as alternatives.

These foundations held, the team found, only when canonical models and metric definitions were enforced in three ways. Tooling routes the agent to them first as a matter of structure. CI makes changes that bypass them fail review. A mandate requires downstream teams to build on the governed layer or explain why they don't. Governance that lacks enforcement, in the authors' view, quickly decays back into the multiple-candidates problem.

Data models and business logic also change constantly, and Anthropic's main defense against that is colocation. Nearly all of its data code, meaning modeling, the semantic layer, reference docs and canonical dashboard definitions, sits in one repo with CI checks that protect integrity across layers. When a modeling change would break a downstream dashboard or invalidate a documented metric, CI flags it and the fix ships in the same PR.